Ifeoma's Model Context Protocol (MCP) server grades practice essays using the client's model. Her code needs to know why a reply ended: the model finished, ran out of room, or wants a tool run. So far she has guessed from the text.

The `stopReason` field of `CreateMessageResult`, the result of `sampling/createMessage`, tells her. SEP-1577, an MCP proposal created on 2025-09-30, tightened two underspecified strings in that result:

```typescript
role: "assistant"
stopReason: "endTurn" | "stopSequence" | "toolUse" | "maxToken" | string
```

The four named values are explicit enums, and the open `string` is kept for compatibility. Ifeoma can branch on the named values, running tools on `"toolUse"`, and she needs a default branch for any other string. SEP-1577 is a historical record, so she verifies the exact values in the current MCP specification.